Knitters using a pattern-design helper often ask about the exact row instructions it gave a moment ago. A recap of the chat may paraphrase those rows, and the developer wants them intact after a restart.

On the Claude Messages API, a message thread is append-only, so threshold compaction (beta, `compact_20260112` edit with `pause_after_compaction: true`) ends with a new thread built from the summary. That create request may also hold recent turns word for word. The `assistant` message with only the `compaction` block comes first, the kept turns follow it, and the last message must be a `user` message.

On models with preserved thinking, remove the `thinking` and `redacted_thinking` blocks from the turns being added. Send the beta headers `message-threads-2026-08-12` and `compact-2026-01-12` as before. Threads support this on the Claude API, Claude Platform on AWS, and Claude in Microsoft Foundry.